Tools firing on a refused turn, on a turn whose tool call hit the token limit, or on a turn whose output failed schema enforcement point to an older Claude TypeScript SDK. The beta tool runner executed those turns' tools regardless of `refusal`, `max_tokens` with a `tool_use`, or `schema_enforcement_failed` in every `@anthropic-ai/sdk` release before 0.121.0. That same version is where the runner begins resuming `pause_turn` on its own. The guard against unwanted execution is a per-turn check of `message.stop_reason` on the result of `finalMessage()`.